A graphic designer at an agency is curious how software could produce ad images and text without a person assembling each piece. Advolve, a digital marketing company whose platform is orchestrated by Claude, began with exactly that problem. Co-founder João Sobreira said the company "started by generating static creative assets and copywriting." To do it, Advolve built an end-to-end system of AI agents that treats an ad as a set of layers: background, art, fonts and copywriting. The agents both generate and evaluate each layer. Their work draws on data from past ads that were successful. By Sobreira's account, this creative system was Advolve's first stage, before it moved on to automating campaigns themselves.